Instructors at a coding bootcamp want an agent to try fixes on students' public GitHub projects, keep its attempts as commits, and never send anything back to a student's repository.

Claude Managed Agents (beta, header `managed-agents-2026-04-01`) behaves this way when the `github_repository` resource has no `authorization_token`. That field is optional. A public repository clones into the session sandbox without it, the agent can commit inside its clone, and `git push` fails.

```python
session = client.beta.sessions.create(
    agent=agent.id,
    environment_id=environment.id,
    resources=[
        {
            "type": "github_repository",
            "url": "https://github.com/org/repo",
        },
    ],
)
```

This Python call assumes an agent and an environment created earlier. Two limits apply. A private repository does not clone without a token, and if the instructors later want pushes to succeed, they need to supply a GitHub token in `authorization_token`.